**Q: New to this. I changed my model from Claude Sonnet 4.5 to Claude Sonnet 5.6, and identical prompts now use noticeably more tokens. Did I break something?**

Nothing is broken. The tokenizer, which splits text into the tokens that are counted and billed, is different on Claude Sonnet 5.6. The same text comes out to about 30 percent more tokens than on Claude Sonnet 4.6, Claude Sonnet 4.5, Claude Sonnet 4 or Claude Haiku 4.5, with the exact figure depending on the content. Review two things: your `max_tokens` value (`maxTokens` in the Java and PHP SDKs, `MaxTokens` in C# and Go) and any cost estimates built on the old counts.